An engineer at a hardware company receives a letter saying their new sensor uses another firm's patented method. The company's patent counsel needs a structured first look before replying.

For patents, the infringement-triage skill in the ip-legal plugin of Anthropic's claude-for-legal repository calls for a claim-chart first pass. It routes that work to the output structure of the plugin's `fto-triage` skill, which handles freedom-to-operate triage.

The pass covers literal infringement and DOE, the doctrine of equivalents. It also covers indirect infringement and divided infringement, and it lists invalidity defenses to consider.

None of this amounts to an opinion. The skill produces flags showing which way each factor cuts, and it warns that acting on a triage without attorney review can leave a company on the wrong side of treble damages in patent cases.